A market research team moves its report generator from direct Messages API calls to Claude Managed Agents, keeping the same model. They never set how much work the model should do, and they expect identical thoroughness after the move. That may not hold. Effort, the control over how many tokens Claude spends, is always on in Managed Agents, and with no value a default level applies. For some models that default is different from the one in the Messages API. The setting also lives elsewhere: the Messages API uses `output_config.effort` on the request, while Managed Agents takes `effort` on the agent's model object or in a session's model override. The team can put its usual level on the agent's model object and use a session's model override when one report needs another level.